`login required — run /login` is a message in Claude Code's agent view, and its fix depends on what comes after it. If another known Claude Code error message follows it, apply the fix for that second message. If no known error message follows, run the `/login` command as the text suggests.